Every morning a junior associate checks what the seller added to the data room overnight, and she wonders whether something could sort the new arrivals for her.

The `diligence-grid` managed-agent template in anthropics/claude-for-legal has two modes, watch and grid, and the mode is selected per steering event. Watch mode monitors the virtual data room for new uploads since a cutoff, classifies each one against the deploying team's diligence request-list categories, and flags uploads in the high-priority categories: Material Contracts, Litigation and IP.

Watch mode classifies metadata and previews, not full documents. For that reason the template's README says to treat the watch report "as a queue, not a filter." An upload tagged "low priority" can still be the side letter that changes the deal, so the associate can use the report to order her reading but should not drop low-ranked items from it.